**Q: We've got a basic Zoom chatbot running and want to do more with it, maybe add AI or have it remember things. Does the Zoom plugin for Claude have worked examples beyond the basics?**

The plugin's Team Chat skill, `build-zoom-team-chat-app`, indexes four examples under Advanced Integration. LLM Integration covers integrating Claude or GPT. Scheduled Alerts combines cron with incoming webhooks. Database Integration stores conversation state, which fits your wish for the bot to remember things. Multi-Step Workflows handles complex user interactions.

The index points to them as `examples/llm-integration.md`, `examples/scheduled-alerts.md`, `examples/database-integration.md` and `examples/multi-step-workflows.md`. The plugin is partner-built and lives in the anthropics/knowledge-work-plugins GitHub repository.